**Seven unprefixed tool names on a Claude Marketplace listing**

Two tool names that mention companies, `search_companies` and `get_company_by_intapp_id`, sit alongside five more general names: `search`, `get_contents`, `find_similar`, `answer` and `research`. None of these seven carries the `dc_` prefix that marks the other ten tools in the same set, such as `dc_query`. The Claude Marketplace lists all of them as tools of the Intapp Celeste connector, which gives Claude access to Intapp Celeste products.